**An effect that appears vertically flipped from the click**

If a backdrop effect shows near the bottom after a click near the top, the two coordinate systems were mixed. In a Claude Code mod for the Desktop app's Code tab (v2.1.326 or later), clicks are reported from the top left corner and shader pixels are located from the bottom left, both on a `0` to `1` scale. Keep the horizontal value and invert the vertical one: send the `ui.pointer` event's `e.x` and `1 - e.y` through `values`, then compare them with `pixel.uv`.

```typescript
// shader file: clickX receives e.x, clickY receives 1 - e.y
const { clickX, clickY } = values({ clickX: [0, 1], clickY: [0, 1] })
```